**Q: I figured the skill download event counts every time a skill lands on someone's machine, syncs included. Can I use it as a usage counter?**

No. In the Claude Compliance API feed (GET `/v1/compliance/activities`), `claude_skill_downloaded` (the `ClaudeSkillDownloaded` object) covers only cases where a member explicitly downloaded a skill's files to their device. Three actions count: using the Download action in Claude, saving a single file from the skill viewer, and an install that the member asked one of their Claude apps to perform.

Several things produce no such record: background syncs to the Claude apps, viewing a skill inside the app, and services that read a skill on the member's behalf.